**`display` in a thinking configuration**

`display` is an optional field of the `enabled` and `adaptive` thinking configurations in the beta Messages API. It controls how Claude's thinking content appears in the response and takes one of four values: `summarized`, `omitted`, `updates` or `titles`. With `summarized`, thinking is returned normally. With `omitted`, the thinking content is redacted, but a signature is still returned for multi-turn continuity. The default value depends on the model.

```json
"thinking": {"type": "adaptive", "display": "summarized"}
```